# Change review: dropping the console organization from Claude Code's managed settings

**Proposed change.** The team no longer wants managed settings kept beside the Enterprise Admin Console for Claude Code in the terminal. The change makes these edits on every machine:

- Removes the organization's ID from `allowedAdminConsoleOrgUUIDs`, and leaves the setting in place with no IDs
- Leaves `enforceAnthropicSignIn`, which the team had set
- Removes `parentSettingsBehavior`

**Comment 1: remove the emptied setting.** Our ID was the only one in `allowedAdminConsoleOrgUUIDs`, so the whole setting should go. The same rule covers `forceLoginOrgUUID` on machines that hold the ID there.

**Comment 2: `enforceAnthropicSignIn` was missed.** We set it, so it needs to be removed as part of this change.

**Comment 3 (blocking): don't remove `parentSettingsBehavior` everywhere.** Several of our computers, SSH hosts, and WSL distributions keep other managed settings, and Claude Desktop runs sessions on our provider there. On those machines the setting has to stay as it is. Claude Desktop passes a policy to its sessions, and Claude Code by default ignores that policy without `"merge"`. The sandbox for Code sessions is part of what would be ignored. Removal is right only on the other machines, where we set `parentSettingsBehavior` for the console.

**Comment 4: add the developer step.** Editing the managed settings isn't the last step, because developers can have a leftover sign-in. The rollout message should ask them to run `claude auth logout` in their terminal. It should also warn that the command removes their other Claude Code logins along with the leftover one.